**Q: If the legal research tool comes up nearly empty, I assume the claude-for-legal vendor review skill just fills in from the web or what the model already knows?**

That is what the skill forbids. Anthropic's vendor-agreement-review skill in the claude-for-legal repository has a rule called "No silent supplement." When a query to the configured legal research tool returns few or no results for a rule the memo needs, such as enforceability of a limitation clause, indemnity scope, or governing-law choice, Claude is to report what was found and stop. It may not fill the gap from web search or model knowledge without asking first. The skill leaves the choice to a person: "A lawyer decides whether to accept lower-confidence sources."